A session that fails to join, components that do not show, CSS that does not load, a JWT token rejected as invalid, or a React 18 peer dependency error are the problems counted as common when building with the Zoom Video SDK UI Toolkit. Help for these lives in `troubleshooting/common-issues.md`, the file that the Zoom plugin's ui-toolkit skill for Claude links from its list of common issues.